**Q: New to security tooling. A ticket says "get Claude's Security posture events into OCSF." What is that acronym, and is this doable?**

OCSF stands for Open Cybersecurity Schema Framework, and the ticket is doable. Security posture events from the Compliance API Activity Feed can be mapped to OCSF, and Anthropic's "Map Security posture events to OCSF" page describes the mapping.

The events in question are activities of type `org_security_control_attestation_updated`, which record what happened to a person's attestation about a security control. You read them from `GET /v1/compliance/activities` with a Compliance Access Key that covers the organization and has the `read:compliance_activities` or `read:org_audit` scope. Each one carries fields such as `id`, `created_at`, `actor`, `control`, `action` and `status`.